**Porting checklist: Claude's resize calculation in another language**

Teams that call the Claude API from outside Python can translate this reference function. It returns the dimensions Claude shrinks an image to, given the model's long-edge limit and its visual-token limit (the cap on an image's processing cost).

```python
import math

def resized_size(width, height, max_edge, max_tokens):
    def fits(w, h):
        return (math.ceil(w / 28) * 28 <= max_edge and math.ceil(h / 28) * 28 <= max_edge
                and math.ceil(w / 28) * math.ceil(h / 28) <= max_tokens)
    if fits(width, height):
        return width, height
    if height > width:
        h, w = resized_size(height, width, max_edge, max_tokens)
        return w, h
    aspect = width / height
    lo, hi = 1, width  # lo always fits; hi never fits
    while lo + 1 < hi:
        mid = (lo + hi) // 2
        if fits(mid, max(round(mid / aspect), 1)):
            lo = mid
        else:
            hi = mid
    return lo, max(round(lo / aspect), 1)
```

- **Keep all three conditions in `fits`.** Claude picks the largest size that preserves the aspect ratio and satisfies both limits. The token condition is the deciding one for most photos and screenshots, so a port that only scales to the edge limit gives wrong answers.
- **Keep the early return.** An image that already fits retains its dimensions.
- **Keep the portrait swap.** Tall images are solved sideways and the result is swapped back.
- **Match the rounding.** Python's `round()` sends an exact half to the even neighbor, so 2.5 becomes 2 and 3.5 becomes 4. The API rounds the same way, and the port must too.
- **Keep the floor of 1** on the computed height.
- **Return unpadded dimensions.** Claude extends every image on the bottom and right to a multiple of 28, leaving the origin in place. The padded size must never be a divisor in coordinate conversion, and your code should not add that padding itself.